**Q: A teammate archived our vault in the Console. Now `runs.py` in the Sentry triage quickstart shows a vault error and `ant apply` says `refusing to apply`. How do I recover?**

For `vault_not_found_error` or `vault_archived_error`, run three commands:

```bash
ant apply --force --yes vaults
./agents/setup.sh
ant beta:deployments unpause --deployment-id $CLAUDE_DEPLOYMENT_ID
```

The first creates a replacement vault. The second adds the credential to it and points the Managed Agents deployment's `vault_ids` at it. The third is needed because the failure paused the deployment.

`ant apply` prints `refusing to apply` when a resource in `claude-lock.json` was changed, archived, or deleted in the Console, and its plan says which one and why. `--force` overwrites the edit or creates a replacement.